Beatriz already uses hooks in her everyday Claude Code work. Asked to change how repositories get fetched before cloud sessions begin on her company's servers, she reaches for the same mechanism and can't see how it would act before a session exists.

Two different features share the word "hook". Claude Code hooks run inside the session. Lifecycle hooks belong to self-hosted environments (public beta on Team and Enterprise plans) and run on the runner, the process you deploy to execute sessions, around the session. They replace stages of the runner's per-session pipeline with your own scripts. Fetching a repository is one of those stages, so Beatriz needs the `checkout` lifecycle hook: an executable file in the directory she gives the runner with `--hooks-dir <path>` or `SELF_HOSTED_RUNNER_HOOKS_DIR`. For behavior inside the session itself, Claude Code hooks remain the feature to use.